**What is Legal Brain Agent? I came across the name while browsing Claude plugins.**

Legal Brain Agent, written 「LegalBrain エージェント」 in Japanese, is a plugin listed on the Claude marketplace at claude.com/marketplace/plugins/legal-brain-agent. Its listing describes it as an AI agent specialized in legal work and built on one of Japan's largest legal databases. The Japanese tagline reads 「日本最大級の法律データベースを基盤にした、法務特化AIエージェント」, which carries that same meaning. It is delivered as an MCP server that connects Claude to the database, and the marketplace page has an "Add to Claude" button. The description of the database's size is the listing's own claim about the product.